**Grader versions and score comparability**

The grader version marks a boundary in an eval's history: scores from a Claude API eval taken before a change to the grader (the scoring function) are not comparable with scores taken after it. The case set and the grader should therefore be versioned together. Two more measures keep the eval reproducible over time, namely pinning its dependencies and specifying its environment.